A bike-share support bot is about to split chats between Claude Sonnet 5.5 and Claude Opus 5.5, each with its own fixed `system` prompt and `tools`. The developer wants to know which request would fail, and in which direction.

That setup was observed on the Claude API on 2026-12-16, with `prefix_mismatch_behavior` in `"error"` mode:

- Sonnet 5.5 to Opus 5.5 returned a 400 on the switch.
- Opus 5.5 to Sonnet 5.5 and back returned a 400 on the return.

Both times the failing `thinking` block was Sonnet 5.5's, rejected by the prefix check, which tests that the conversation before a block is unchanged. In `"drop_block"` mode, only the other model's blocks are dropped.

To avoid both outcomes, send the two models the same `system` and `tools`.